An MCP tunnel lets a Claude Managed Agents (beta) agent reach a private MCP server, with either a cloud environment or a self-hosted sandbox. Self-hosting alone doesn't provide that access: bash tools, file tools, and custom tools served by your worker program run inside your network, but Anthropic, not the worker, connects to the agent's MCP servers. MCP tunnels are in research preview, need an access request, and are available only on the Claude API.